A platform architect has seen a single feedback-driven bot work in a demo and wants to know whether the idea holds up across a whole project with several kinds of agents.

The Claude Platform article "How Warp builds self-improving agents on Claude," dated August 26, 2026, reported that Warp was running this mechanism at scale across its open-source repo. The mechanism pairs a base skill, a file of domain instructions, with an improver skill that reads human feedback and proposes edits to the base skill as pull requests. At Warp, spec-writing agents, review agents and triage agents each carried their own self-improvement loop. Warp founder Zach Lloyd described the volume in the article: "We have hundreds of people contributing and we're doing thousands of code reviews."